A developer who wants the current Opus model on Claude Platform should choose Claude Opus 5.6, which is also the recommended migration target for applications built on the previous version. That earlier version remains available, but it is labeled legacy, with the exact status "Active (legacy)". The model in question is Claude Opus 5.5, whose release date was September 22, 2026.